**Listing Artifacts owned by organizations under a parent organization**

To obtain a list of the Artifacts that belong to organizations beneath the parent organization, a caller of Anthropic's Compliance API sends a `GET` request to the `code/artifacts` path under the `/v1/compliance/apps` prefix. The listing is defined by ownership: the Artifacts returned are those that such organizations own. This endpoint is named List Code Artifacts:

```
GET /v1/compliance/apps/code/artifacts
```